**Q: Why did TRY pick Claude Enterprise over the other AI options it looked at?**

TRY, Norway's largest communications group, evaluated several AI solutions, and Anthropic's case study gives output quality and reliability as the factor that stood out. TRY found Claude's responses more nuanced, creative and trustworthy for client-facing work than those of the other models it tested. Two further factors mattered. Enterprise-grade security was essential because TRY handles confidential client information. Claude's adaptability across diverse use cases also meant that one product could serve multiple departments with different creative and strategic needs.